**Changing the Claude Code managed settings mode and reordering the RBAC Groups takes two separate API requests, right?**

No, one request can do both. The Claude API's beta endpoint Update Claude Code Managed Settings Configuration changes the organization's Claude Code managed settings mode, the RBAC Group order, or both together, and it does so in one atomic write:

```
POST /v1/organizations/claude_code/managed_settings/configuration
```

You can use it to change only the mode, only the order, or the two at once. To read the current mode and order, send a `GET` to the same path, which is the Get Claude Code Managed Settings Configuration endpoint.